**My understanding is that the Introhive plugin for Claude runs on live relationship data. Have I got that right, and what kind of data is it?**

You have, going by Introhive's own description. Its listing in the Claude marketplace says the Introhive MCP Server is powered by three things: live relationship scores, engagement trends and network paths. Introhive ties these inputs to a claim about the result, saying that with them "your agents move from answering questions to responding like they've been at your firm for years." That sentence is the vendor's characterization of its product, which is built for professional services firms and is described as giving Claude real-time access to a firm's collective relationship network.